**Our app has a live chat plus a nightly job that tags articles, both calling the Claude API the same way. Does that distinction matter for cost?**

It does, and a cost profile has a check for it: latency tolerance. For each call path, ask whether a user is waiting on every response or whether some of the work can be batched.

In your case someone is waiting in the live chat, while the nightly tagging job looks like work that could batch. Batch processing is one of the free wins, the levers that lower what you pay without lowering output quality. Its price is time: several cost levers add latency, and batch does so above all. When response time matters too, report seconds beside dollars in your findings.